The "send gate" is a closing note that the legal-hold skill, in Anthropic's litigation-legal plugin (claude-for-legal repository), instructs Claude to append to the in-chat preview of a hold notice. It is stripped out before the notice goes to custodians, the people told to preserve material. Its text reads:

> This is a draft legal hold notice for attorney review, not a notice ready to issue. Issuing a hold triggers preservation obligations the company will be judged on in any later spoliation argument, and the notice itself may be discoverable. A licensed attorney reviews, approves, and issues. Do not distribute this draft unreviewed.